**Which skill in Tumblr Posts Skills - Automations.app handles asks and discussion prompts?**

That is tumblr-community-conversation. The listing for Tumblr Posts Skills - Automations.app in the Claude marketplace says this skill drafts three things: useful community prompts, discussion starters and responses to authorized Tumblr asks. Two qualifiers in the description matter. The asks it responds to are specified as authorized ones, and the drafting is done with respectful boundaries. The listing's verb is "draft", so what it describes is the skill preparing the wording of a prompt, a starter or a reply.